**Getting bug findings onto a pull request**

Andrei leads a mobile team. He had been asking Claude Code to look for bugs and then pasting each finding into GitHub by hand, line by line.

The `/code-review` command fits. Claude Code 2.1.147 (May 21, 2026) renamed `/simplify` to `/code-review`, which reported correctness bugs at a chosen effort level:

```
/code-review high
```

Passing `--comment` posted the findings as inline GitHub PR comments, which replaces Andrei's pasting. That release removed the old cleanup-and-fix behavior.

The names shifted again within days. Version 2.1.152 (May 27, 2026) made `/code-review --fix` apply findings and had `/simplify` invoke it, and 2.1.154 (May 28, 2026) turned `/simplify` into a cleanup-only review that applies its fixes.